**Can I limit what Claude's OpenTelemetry export sends? I want traces from only a couple of workspaces, and maybe metadata alone.**

Both choices are fields on the destination, the Claude Console configuration that directs Claude API spans to your observability platform.

**Span content**, in the **Traces** section, has two options: **Metadata only** and **Full content**. Pick the first if metadata is what you want.

**Workspaces** determines whose spans the destination receives, and it offers three options: **All**, **Selected** and **All except**. For a couple of specific workspaces, use **Selected**. To cover everything apart from a few, **All except** is the better fit.